# Choosing a Starting File from the Claude Code Settings Examples

An administrator configuring Claude Code, Anthropic's terminal-based agentic coding tool, can begin from one of the sample files in `examples/settings` in the anthropics/claude-code repository. The README warns that its configuration examples are community-maintained and may be unsupported or incorrect, so the chosen file is a starting point to adjust.

**Are two restrictions enough?** Pick `settings-lax.json` if the goal is only to block plugin marketplaces and disable `--dangerously-skip-permissions`. It applies nothing else from the README's comparison table.

**Should users and projects lose the ability to define their own rules and hooks?** `settings-strict.json` blocks both user- and project-defined hooks and user- and project-defined permission `allow` / `ask` / `deny` rules. It also denies the web fetch and search tools, requires approval for the Bash tool, and keeps the two restrictions of the lax file. It does not require Bash to run in a sandbox.

**Must Bash be sandboxed?** Among these three files, that requirement comes from `settings-bash-sandbox.json`, which pairs it with the block on user- and project-defined permission rules. Plugin marketplaces are not blocked by this file, and `--dangerously-skip-permissions` is not disabled.

**Does the organization have the HIPAA configuration applied?** In that case the folder supplies `settings-hipaa.json` and `managed-mcp-hipaa.json`, a fuller `managed-settings.json` and `managed-mcp.json` pair. It includes sandboxing, a network allowlist, credential protections and local data retention. Read `README-hipaa.md` first, since it explains each choice and what to edit before deploying.